**I'm new to Anthropic's Operations plugin. Does its compliance skill have certain words it's supposed to respond to, or do I just describe what I'm doing?**

Both routes are covered. The description of the compliance-tracking skill, in the anthropics/knowledge-work-plugins repository, names six trigger phrases: "compliance", "audit prep", "SOC 2", "ISO 27001", "GDPR" and "regulatory requirement". Three of those are general terms and three are names of compliance frameworks. The same description adds that the skill applies when a user needs help tracking, preparing for or documenting compliance activities, so it is meant for those requests even when none of the six phrases appears.